**Q: `capp_` or `apr_`: which one goes in the URL when creating a Claude Tag domain rule?**

The `capp_` one. In the Claude API's beta Create Bundle Domain endpoint, `POST /v1/organizations/claude_tag/bundles/{bundle_id}/domains`, the path parameter `bundle_id` is the identifier of the Bundle, and Bundle identifiers start with `capp_`.

An `apr_` identifier belongs to the thing you are creating: the Bundle Domain, a network rule that allows or blocks requests in the sessions that can use the Bundle. It comes back as `id` in the response, next to the Bundle's own identifier in `bundle_id`. Here are those fields from a response:

```json
{
  "id": "apr_01SvpyRQK3nN6eH9uhRA7n1q",
  "bundle_id": "capp_011CZkZjLP1cWxj5EtMmdgbq",
  "type": "bundle_domain"
}
```